The accountants at a regional firm have no git on their laptops, yet the systems administrator wants to hand them the firm's in-house Claude Desktop plugins. He had been considering installing git everywhere just for that purpose.

He can leave git off. For third-party (3P) deployments, Claude Desktop v1.32352.0 (2026-08-17) added a `url` source to `allowedPluginMarketplaces`, the beta setting for admin-configured plugin marketplaces. A `url` marketplace is a hosted `marketplace.json` that delivers plugins as zip archives over HTTPS, with no git on the device.

He hosts the `marketplace.json` manifest, packages the plugins as zips, and adds the marketplace as a `url` source. Setting `manifestSha256` pins the exact manifest. That pin is required for automatically installed plugins, so he must include it if the plugins are to arrive on the accountants' laptops without anyone installing them.